**Worked Example: Updating a law-student Profile After Adding a Connector**

A second-year student has finished setup of the law-student plugin from Anthropic's claude-for-legal repository. Setup ran the cold-start-interview skill through its five parts: Part 0 on who is using the plugin (student, grad or other) and what is connected, such as document storage; Part 1 on where the student is; Part 2 on drill-me versus explain-to-me learning; Part 3 on strong, shaky and avoided material; and Part 4, the materials intake.

Those answers went into the practice profile at `~/.claude/plugins/config/claude-for-legal/law-student/CLAUDE.md`. The skill built that file on the template at `${CLAUDE_PLUGIN_ROOT}/CLAUDE.md`, made any missing parent directories, and included two named sections, `## Who's using this` and `## Available integrations`.

Later the student adds an MCP connector for document storage. Only the connection half of Part 0 is now out of date, so the student runs:

```
/law-student:cold-start-interview --check-integrations
```

This flag exists for use after a connector is added or removed. It repeats the integration-availability check alone and updates `## Available integrations`, leaving the role and every other part of the profile untouched.

The new connector can be reported in two ways. If an MCP tool call to it actually succeeds, the skill permits Claude to mark it ✓. If it is configured but has not been tested, the mark is ⚪, with a one-line how-to for confirming it. An entry in `.mcp.json` is never enough for a ✓, since the skill holds that this "misleads users into thinking something is wired up when it isn't."